**Q: Before I leave thumbs up / thumbs down feedback enabled for our Claude Console organization, where can I read about what Anthropic does with it?**

Anthropic's Privacy Center covers this in an article titled "How long do you store my organization's data?" Although the title mentions storage, the article gives more information on how Anthropic collects, uses, and stores feedback data. Once you have read it and made a decision, an Admin of your Claude Console account can toggle the feedback switch on or off. That switch is under Usage data and feedback on the Data retention page at platform.claude.com/settings/privacy.